A page that redirects to a different site can keep a fetch failing in self-hosted Claude Managed Agents, even after your client has sent its address in a user message. Supply the URL where the redirect ends up. Placing the address in a user message is itself the first remedy, needed because `web_fetch` takes URLs only from certain sources and refuses others with the error `url_not_in_prior_context`.